**If a teammate keeps a plugin in their own personal marketplace, do admins just get a stub, or can we see what's in it?**

You get the full entry. On Claude Enterprise, the List Plugins endpoint (`GET /v1/organizations/plugins`) reports Plugins from members' personal plugin marketplaces in the same detail as Plugins from the organization's own marketplaces.

The files are reachable too: they can be downloaded through the Plugins API's version archive endpoint. Be aware that such downloads can be recorded on the Compliance API activity feed, and the version archive endpoint's reference states when that happens. The Plugins API is unavailable to Claude Platform (Claude Console) organizations and to organizations with HIPAA readiness enabled.